The gateway in the Kubernetes tier of the Claude Cookbook recipe "Hosting your agent" sits in front of the Python Claude Agent SDK agent and authenticates callers. It forwards only the `session_id`s that a caller owns, which supplies the auth that the agent's HTTP server, `server.py`, leaves out. Every session is scoped to the tenant that created it. A request for one tenant's session that carries a different tenant's bearer token receives a 403.